**SEP-2549 and existing MCP servers**

SEP-2549 "TTL for List Results", a Final Model Context Protocol (MCP) proposal created 2026-04-09, introduces `ttlMs`, a freshness period in milliseconds for results such as `tools/list`. According to its backward-compatibility terms, existing servers that do not provide `ttlMs` continue to work unchanged. No existing fields or behaviors are modified or removed. Clients that talk to such servers SHOULD assume a `ttlMs` of 0 (immediately stale) and rely on their own caching heuristics or notifications. The proposal preserves the design as accepted; the current MCP specification is the authority on requirements.